# How to customize the scheduled repository reviewer

The Claude Cookbook recipe "Build a scheduled repository reviewer" (published August 26, 2026) uses the Python Claude Agent SDK to run a read-only review agent on a schedule. It ships as a notebook plus a companion script, `scheduled_review.py`. The first run performs a full baseline review, and each later run is a follow-up that resumes the previous session. Four settings adapt the reviewer to your repository.

1. **Aim the follow-up prompt.** Tell the reviewer what to track from cycle to cycle. New dependencies, breaking API changes and TODO debt are typical targets.

2. **Extend the schema.** The reviewer answers in a structured reply defined by an `output_format` schema. Add whatever fields your alerts need, for example a severity on each finding, and the reply comes back validated against what you declared. The script carries its own copy of the schemas and of the readers that consume the reply, separate from the notebook's copy. When you customize either one, change both.

3. **Check the bounds.** `max_turns` caps the agent loop and `max_budget_usd` caps the spend. In `scheduled_review.py` both are set at the top of the file, with defaults that leave headroom for a real repository. The values in the notebook's cells are sized for the three-file sample repository, so start from the script's defaults for real work.

4. **Choose the model.** The `MODEL` alias selects the model, and swapping it trades cost against capability. Because the model is pinned there, a change happens only when someone deliberately makes it.

After editing, run the script by hand from its service directory:

```bash
cd /srv/reviewer && . ./reviewer.env && .venv/bin/python scheduled_review.py /path/to/your/repo
```